After watching a labmate lose months to a failed assay, a research technician turned graduate student wants to plan for bad days before they arrive. Phase 7 of the Skill 9 Meta-Framework, in the scientific-problem-selection skill of Anthropic's Bio-Research plugin, covers this. It is Adversity Preparation (Skill 6) and takes about 2 days.

The steps are to anticipate likely failure modes, identify an upgrade opportunity for each one, map the project ensemble (the family of related projects), create crisis response protocols, and write an Adversity Playbook of 2-3 pages. Pairing each failure with an upgrade matters because the checkpoint asks for more than repairs: "Are you prepared to see adversity as opportunity? Have you planned how to upgrade, not just fix?" A playbook that lists only fixes doesn't meet that checkpoint.